**Textbook passage: three ways a Claude API savings estimate overstates itself**

To rank cost levers for a Claude API workload, an analyst gives each a savings ceiling, the upper limit on what it could save. A ceiling is a share of some pool of spend, and the errors below all come from making that pool too large.

The first error is to treat all uncached input as cacheable. A usage report's `uncached_input_tokens` mixes two things: a prefix that stays the same from request to request, and payload unique to each call. Prompt caching can never apply to the second. The measured figure therefore has to be blended with a profile of the request-building code before it yields a caching ceiling.

The second is to treat a model's whole spend as batchable. A profile grouped by model says nothing about whether anyone is waiting for a response, and batch processing suits only traffic that can wait. Segmentation fills the gap in three moves. Grouping by `service_tier` shows what already runs as batch. A finer `time_bucket_width` brings out scheduled spikes. The application's owner then identifies which traffic tolerates delay.

The third is to let two levers draw on one pool. Consider a style guide inlined in every prompt. It can be cached, or it can be deleted, and each option has a legitimate ceiling when considered alone. Both options claim the same input tokens, however, so the ceilings are mutually exclusive. An estimate that adds them has counted the style guide's cost twice.

In the first two cases the correction needs information that aggregate token counts lack, namely the code and the owner's knowledge of the traffic. In the third it needs a comparison of which tokens each lever claims.